A developer who submits a remote MCP server to Anthropic's directory for Claude still has a step to take after approval: publishing the listing. Before that point, an automatic scan checks the submission for policy compliance, and this scan applies to every MCP connector submitted. The default outcome is approval as a Community connector, although Anthropic may escalate a listing to Verified review.